Two Claude API requests can use different amounts of thinking tokens even though both have thinking enabled. Such variation is expected when Claude itself determines, dynamically, how much to allocate to thinking. A developer tracking consumption in that setup should not count on one steady thinking figure across calls. The feature that works this way is called adaptive thinking.